**Our self-hosted Claude Managed Agents sandboxes are still on `v1alpha1`, and GKE hasn't removed it yet. How urgent is the migration?**

That depends on your GKE version:

- **Before 1.36.3-gke.1767000:** GKE serves the Agent Sandbox add-on's `v1alpha1` API. Hold automatic upgrades, and then move to `v1beta1`.
- **1.36.3-gke.1767000 or later, but before 1.37.2-gke.1325000:** GKE serves both APIs, yet sandboxes that haven't moved can break. Hold upgrades and move immediately.

Having both APIs available is therefore no reason to wait. Holding upgrades means configuring a GKE maintenance exclusion, and the move must finish before the exclusion ends. From 1.37.2-gke.1325000, `v1alpha1` is gone and a recovery procedure applies instead.